For `~~knowledge base`, the placeholder for a connected wiki, the search-strategy skill in Anthropic's enterprise-search plugin defines two ways to search. Conceptual queries use semantic search with a `descriptive_query`. Exact terms use keyword search with a `query`, and wrapping the terms in escaped quotation marks matches an exact phrase. The skill's examples show the semantic form, the keyword form and the exact-phrase form:

```
descriptive_query: "API migration timeline and decision rationale"
query: "API migration"
query: "\"API migration timeline\""  (exact phrase)
```